HIPAA readiness for the Claude API, the arrangement for processing protected health information under a Business Associate Agreement (BAA), has two setup paths. In the first, an eligible organization enables it directly in the Claude Console by accepting Anthropic's standard BAA. In the second, an organization that requires a negotiated BAA works with its Anthropic account team. The choice turns on eligibility for the Console path and on whether the standard agreement meets the organization's needs.